The workspace without EFS serves customers who aren't eligible for Enterprise Frontier Safeguards. A company offering EFS on Claude Platform creates it separately, ahead of serving any such customer, with EFS off and Human Review (an Anthropic team's review of safety monitoring findings) on. Any model that requires 30-day data retention needs the **Anthropic managed** card in this workspace; that card is how the Claude Console offers storage run by Anthropic.